**Blocked hosts, CORS, redirects and bad URLs for Claude for Microsoft 365 skills**

When the network blocks a skill file's host, the CORS headers are absent, or the server issues a redirect, the browser leaves the Claude for Microsoft 365 add-in with a missing or incomplete response. Such a failure is the usual explanation for `TypeError` in the `reason` field of the add-in's `Bootstrap skill failed to load` warning record, which goes to the organization's OpenTelemetry collector. If instead an entry in the bootstrap endpoint's `skills` array of admin-provisioned skills gives an address that isn't valid HTTPS in `url`, the field reads `url_refused`.